Defining the shape and starting values of data for a custom UI component in the email-agent demo (anthropics/claude-agent-sdk-demos) is done in a TypeScript file placed in `agent/custom_scripts/ui-states/`, such as `my-state.ts`. The file exports a `config` that holds an `id`, a `name`, a `description` and an `initialState`. Such a file is a UI state template, and its `config` is typed with `UIStateTemplate`, imported from `'../types'`.

```typescript
import type { UIStateTemplate } from '../types';

interface MyState {
  items: Array<{ id: string; name: string }>;
  count: number;
}

export const config: UIStateTemplate<MyState> = {
  id: 'my_state',
  name: 'My State',
  description: 'Items and their count',
  initialState: { items: [], count: 0 }
};
```